# How to get accurate structured JSON from Claude Sonnet 5.5 on multistep tasks

These steps apply to Claude API requests in which Claude Sonnet 5.5 must reason through a few steps, such as adding up invoice figures or ordering candidates by a rule, and then return JSON.

1. **Request the format through structured outputs wherever they are available.** Structured outputs make the response text conform to your schema, which removes the job of extracting JSON from surrounding prose. Prefer this to describing the format in the prompt.

2. **Understand where the reasoning happens.** Because the text contains nothing except JSON, the model has only its thinking in which to calculate. Claude Sonnet 5.5 often goes straight to an answer on such tasks, particularly when effort (the control over how much it thinks) is `low` or `medium`, and the result can be less accurate.

3. **Use adaptive thinking and ask for thought.** Put this sentence last in the system prompt:

   ```text
   Think the problem through before you answer.
   ```

   The model then thinks more often. At `high`, accuracy comes near the `xhigh` result while output tokens rise modestly. At `low` and `medium`, accuracy improves but stays short of what `high` achieves, and the token increase is bigger.

4. **Alternatively, raise effort to `xhigh`.** With adaptive thinking, that level is the most accurate on these tasks whether or not the sentence is present. It consumes more output tokens than `high`.

5. **Guard against runaway thinking.** At `low` and `medium`, Claude Sonnet 5.5 with structured outputs occasionally thinks until `max_tokens` runs out. Retry any response whose `stop_reason` is `"max_tokens"`, even when its JSON is valid.